The Google connectors in Claude Tag cover Google Drive, Google Calendar, and Gmail. Once an admin connects them, Claude can read documents, spreadsheets, calendar events, and email in any channel where the connector is on. Claude makes the connection with its own credential instead of a person's, and the admin creates that credential through either Google sign-in or a GCP service-account key.